`mcp-tunnel-setup` is the name that selects a failed setup Job and its objects left behind by a removed Helm install of a Claude Enterprise MCP tunnel. After deleting the install's Secrets, run `kubectl -n mcp-tunnel get pods,secrets`; nothing from the install should appear except renewal pods that stay on Argo CD. If the failed Job or its pods remain, run:

```bash
kubectl delete job,sa,role,rolebinding,netpol -n mcp-tunnel \
  --field-selector metadata.name=mcp-tunnel-setup
```

On Argo CD, an object that stays needs its `argocd.argoproj.io/hook-finalizer` finalizer removed, for example with `kubectl edit`.